The same entry, `example.com`, goes into two lists on a bike-sharing company's self-hosted Claude Managed Agents server. Afterward the agent reads pages at `status.example.com` without trouble, yet a repository at `git.example.com` is rejected.

The two allowlists treat subdomains differently. In `web_tools.allowed_domains`, which names the only domains that agents can read through the `web_search` and `web_fetch` tools, an entry covers its subdomains. That is why the status page loads.

In `git.allowed_hostnames`, which names the Git hosts that a session's repositories can be on, a hostname matches exactly. An entry doesn't extend to subdomains, and wildcards aren't supported, so a pattern with an asterisk is no fix either.

The developer should add `git.example.com` itself to `git.allowed_hostnames`, plus a separate entry for each other Git hostname in use, and then restart the server. The web list can stay as one short entry.